One lavender candle that normally sells slowly jumped to the top of a candle maker's weekly sales report, and she is tempted to stock up heavily. The inventory-planner skill in Anthropic's small-business plugin tells Claude to pause in this case. It compares an item's 7-day velocity with its 28-day velocity, each being units sold per day over that window. When the two disagree by more than 50%, Claude is to look at the underlying orders before recommending anything.

The skill's reason is that a spike may come from a single buyer. In its words, "One wholesale order of 40 units makes a slow item look like a bestseller for exactly one week, and ordering into that spike is how a pallet gets bought." The candle's order detail shows whether many customers bought it or one shop placed a wholesale order.